Which hosting platform an application uses for Claude decides whether it can upload a manual once and cite it by ID in later requests. That pattern depends on the Files API, which returns an identifier used as `file_id` in Messages API content blocks. Two platforms lack it: Google Vertex AI and Amazon Bedrock. A design built around stored uploads and `file_id` references will not work when Claude is accessed through either one.